**In what order does the lead-finder skill hand over a prospect list? Does it go straight into my CRM?**

No, the CRM comes last. The lead-finder skill, part of Anthropic's Small Business plugin in the anthropics/knowledge-work-plugins repository, has an output template that fixes the sequence in one line: "Chat summary first, XLSX second, CRM write only after approval." The business owner first reads a short summary in the conversation, then gets the full prospect list as an XLSX spreadsheet with all its columns. Records are created in the CRM, the owner's customer database, only once the owner has approved that step.